**Matching a returned account, project or tenant to the customer**

Compare first, then add. When key details come back, the platform checks them against its own records, or asks a contact it trusted beforehand, to establish that the AWS account, Google Cloud project or Azure tenant really is the customer's. The step exists because control over encrypting the customer's data rests with the key's owner, and Anthropic doesn't look into ownership. This confirmation comes ahead of adding a customer-held key in Enterprise Frontier Safeguards (EFS) on Claude Platform, in the Claude Console and the Admin API alike.